SEP-2484 (created 2026-03-27) has no direct security implications for the Model Context Protocol (MCP), and it mandates no security-specific conformance coverage beyond what the MUST requirements of the underlying SEP already call for. It does note an indirect benefit. Conformance tests that exercise security-relevant behavior, such as auth flows, input validation and transport security, catch regressions and so improve the security posture of the MCP ecosystem.